**What exactly can `agent_with_overrides` change on a Claude Managed Agents session? And must I give a version?**

It can override five agent settings: `model`, `system`, `tools`, `mcp_servers` and `skills`. The `version` key is optional in this form, so you may include it or leave it out. `agent_with_overrides` is one of the three forms that the required `agent` field accepts on session creation. Here it swaps the system prompt in TypeScript:

```ts
const session = await client.beta.sessions.create({
  agent: {
    type: "agent_with_overrides",
    id: agent.id,
    system: "You review pull requests and reply briefly.",
  },
  environment_id: environmentId,
});
```

The overrides apply to the session being created and to nothing else, so other sessions that use the same agent are unaffected. The agent must still exist first, because the form refers to it by `id`.